**`description` length: three to four sentences**

`description` is the text that explains a Claude Managed Agents (beta) custom tool, an operation your application runs, to Claude. The recommended length is three to four sentences for each tool, and a complex tool should get more. No other factor comes close to it in tool performance. The reason is context: given more of it, the agent's model, such as `claude-opus-5-6`, is better at determining when to use the tool and how.